`AWS_REGION`, when exported in the shell, can override the region that CDK deploys to. During deployment of the Long-Horizon Coding Agent demo (anthropics/riv2025-long-horizon-coding-agent-demo), a shell session had the variable set to a non-target region; CDK, which deploys the project's infrastructure, picked it up, tried to deploy there, and failed with VPC-not-found errors. The demo's `LEARNINGS.md` offers two fixes. One is to always pass the target region explicitly:

```bash
make deploy-infra AWS_REGION=<REGION>
```

The other is to run `unset AWS_REGION` beforehand.